To lay out an empty Claude Code plugin before its components are written, the plugin-dev workflow has Claude make a `.claude-plugin` directory and one directory per skill, each meant to contain a SKILL.md:

```bash
mkdir -p plugin-name/.claude-plugin
mkdir -p plugin-name/skills/<skill-name>
```

Two further directories are conditional and get created only when needed:

```bash
mkdir -p plugin-name/agents
mkdir -p plugin-name/hooks
```

No `mkdir` line is given for `plugin-name/commands/`; a comment calls it a legacy alternative and says to prefer `skills/`. This scaffolding comes from Phase 4 (Plugin Structure Creation) of the `/plugin-dev:create-plugin` command.